**I have an idea for a new starter project built on the Claude API. Would Anthropic's claude-quickstarts repo accept something from an outside developer, and how would I propose it?**

Yes. The README of the anthropics/claude-quickstarts repository, the collection called Claude Quickstarts, says that contributions are welcome. It names two kinds: ideas for new quickstart projects and improvements to the quickstarts that already exist. For either kind, the README asks contributors to open an issue or submit a pull request on the GitHub repository. Someone proposing a new project and someone improving an existing one, such as the Customer Support Agent or the Financial Data Analyst, therefore use the same two routes.